**Q: I thought the HR plugin in Claude Cowork was only for writing performance reviews. I need attrition and headcount numbers for a leadership meeting. Do I need something else?**

You can stay in the same plugin, because it does more than reviews. The Human Resources plugin for Claude Cowork includes a skill called `/people-report`, which generates headcount, attrition, diversity or org health reports. That matches your request for attrition and headcount reporting. The skill you were thinking of is `/performance-review`, a separate skill in that plugin that structures an individual review with self-assessment, manager template and calibration prep. If your admin manages plugins, the Human Resources plugin may not be available to you yet.